**Scheduling a repeating Zoom meeting**

A standup held every day or a sync held each week at a fixed time is created through the Zoom REST API with a `POST` to `/v2/users/me/meetings`. The cadence sits in a `recurrence` object, where `type: 1` is daily, `type: 2` is weekly and `repeat_interval` controls frequency (1 meaning every day on a daily meeting). The Zoom plugin's Meeting Automation guide shows a weekly case:

```javascript
{
  topic: 'Weekly Team Sync',
  type: 8,
  start_time: '2024-01-15T14:00:00Z',
  duration: 60,
  recurrence: {
    type: 2,  // Weekly
    repeat_interval: 1,
    weekly_days: '2,4',
    end_date_time: '2024-12-31T00:00:00Z'
  }
}
```

The top-level value identifying a fixed-time recurring meeting is `type: 8`.